Two jobs sit on the desk of a developer at an online furniture shop. One is tagging 800 old product reviews by topic for a quarterly report. The other is a chat window where shoppers ask about delivery and expect an answer while they watch the screen.

The review tagging belongs in a Message Batch, a group of requests sent to the Claude API together at half the price of standard requests. Batches suit work in which an app sends Claude hundreds of requests and doesn't need the replies right away. Labeling data is one such job, as are summarizing a large set of documents and testing a prompt against hundreds of examples.

The chat window should keep using standard requests. A batch can take up to 24 hours, and whenever a person is waiting for a reply, a standard request is the right choice.